Kofi, a QA engineer, is writing unit tests for code that displays his company's Claude automation accounts. He has no admin token on his laptop, so he has been guessing at sample values for a mock.

Realistic values are available from the example response of List Service Accounts (`GET /v1/organizations/service_accounts`) in the Claude API's beta organization API. The sample account has `type` set to `"service_account"`, an `id` that starts with `svac_`, the `name` `"ci-deploy-bot"` and the `organization_role` `"admin"`:

```json
{
  "id": "svac_01SDCCSbTxrXDpWc1phhtcfK",
  "name": "ci-deploy-bot",
  "organization_role": "admin",
  "type": "service_account"
}
```

This excerpt omits the account's other fields, such as `created_at` and `description`. In a full mock, the object sits inside the response's `data` array. Calling the live endpoint requires an `org:admin`-scoped OAuth access token; Admin API keys are not accepted.